**One generator process fails during a load test**

If a child process dies outright while the MCP Inspector CLI is spreading load over several processes with `--load-workers`, the CLI waits for the others to stop and then exits using that process's exit code. Gentler endings are shared too: an early stop in any worker ends the whole group under one `stoppedEarly` reason, and interrupting with Ctrl+C stops everything while still producing the combined summary. The code that identifies the outright failure case is `load_worker_failed`.